**Q: I tend to rush through setup interviews. If I'm vague about something while running `/legal-clinic:build-guide`, I assume Claude is meant to pad the guide with reasonable-sounding content?**

No, the instructions say the opposite. The `build-guide` skill in Anthropic's legal-clinic plugin (claude-for-legal repository) tells Claude to fill every section of the practice-area guide from the supervising attorney's answers. Its wording is: "Leave a section empty only if the supervisor said so — do not invent content." Your red flags, refer-out criteria and local-rule pointers are therefore supposed to come from what you say in the interview. If you want part of the guide left blank, tell Claude that explicitly, since your say-so is the only condition under which the skill permits an empty section.